**Stopping the open file's path from joining every message**

In the Claude Code extension for VS Code, your messages carry the path of whichever file is open in the editor, and this happens by default. If you would rather have the path sent only when it accompanies a text selection, one option does that. It needs v2.1.271 or later of the extension. Search VS Code's settings for `claudeCode.attachOpenFile` and turn it off.